**`BetaClaudeTagSlackChannel`**

`BetaClaudeTagSlackChannel` is the object that the Claude API's beta Get Slack Channel endpoint returns from `GET /v1/organizations/claude_tag/slack_channels/{id}`. It represents a Slack channel set up for Claude Tag. The settings inside it depend on the request: by default they are the ones the channel stores, and with the query parameter `include_inherited` set to `true` they are the ones that apply in the channel once higher settings levels are counted.